Between reading a memory and writing back an edited version, another writer may change the same file in a Claude Managed Agents memory store (public beta). A read-modify-write cycle can avoid clobbering that change through optimistic concurrency, a check attached to the write itself. The check is the `precondition` accepted by `client.beta.memory_stores.memories.update` in the Python SDK, and `content_sha256` is its only supported type.